**Q: Can I just grab any field called `text` from the Claude API's raw stream and stitch the values together? Trying to keep my parser tiny.**

Be more selective than that. In the raw Server-Sent Events (SSE) stream, the reply's words are in `delta.text` of `content_block_delta` events whose `delta.type` is `text_delta`. Two events from a text block show where `text` appears:

```
event: content_block_start
data: {"type":"content_block_start","index":0,"content_block":{"type":"text","text":""}}

event: content_block_delta
data: {"type":"content_block_delta","index":0,"delta":{"type":"text_delta","text":"Hello"}}
```

The first event announces a block with `content_block.type` of `text`, and its `text` string is empty. The second holds the content, `Hello`. A small parser needs two checks, the event type and `delta.type`, before appending `delta.text`.